**Wording the `content` of a browser error result**

The text `content` of an `is_error: true` result is how a browser executor (your code that runs the calls) explains a failure in the Claude API's browser use tool. On models that support `browser_toolset_20260801`, such as `claude-opus-5-6` and `claude-sonnet-5`, Claude reads this text and adapts to it, so the wording should be specific. Compare two messages for one failure:

```text
Error: navigation failed
```

```text
Error: Navigation to https://example.com/status timed out after 30 seconds. The page may be unavailable.
```

The first offers nothing to act on. The second names the URL, the kind of failure, the time waited, and a possible cause.